An admin screen is next on the roadmap for a language school's tutoring tool. Teachers have been sending worksheets to Claude through the Go backend, and staff now want to see what has been uploaded, check the details of one item and remove outdated worksheets. The developer has been tracking this in a hand-kept spreadsheet.

The Claude API's Files API, which holds those uploads, has operations for these tasks. In the Claude API Go SDK, `client.Files` offers four methods besides `Upload`: `List`, `Delete`, `Download` and `GetMetadata`. The overview table maps to `List`, the detail view to `GetMetadata`, and the remove button to `Delete`. `Download` completes the set. The Files API is out of beta, so `client.Files` is used with no beta header, which requires Go SDK version 1.65.0 or later.